Where does the argument schema go, and where does the implementation go, when a .NET application exposes a function to Claude? With the Claude API's C# SDK tool runner (beta), which executes tools as Claude calls them, one object holds both. The schema's `Properties` and `Required` list form an `InputSchema`, which sits beside a `Name` and `Description` in a `BetaTool` assigned to `Definition`. The implementation is the async `Run` delegate, which reads each argument from `toolUse.Input`. That object, which also has its own `Name`, is a `BetaRunnableTool`. `CallExternalWeatherService` here is a placeholder for your code.

```csharp
var tool = new BetaRunnableTool
{
    Name = "get_weather",
    Definition = new BetaTool
    {
        Name = "get_weather",
        Description = "Get the current weather in a given location.",
        InputSchema = new InputSchema
        {
            Properties = new Dictionary<string, JsonElement>
            {
                ["location"] = JsonSerializer.SerializeToElement(new { type = "string" }),
            },
            Required = ["location"],
        },
    },
    Run = async (toolUse, cancellationToken) =>
    {
        var location = toolUse.Input["location"].GetString()!;
        return await CallExternalWeatherService(location, cancellationToken);
    },
};
```